An account executive (AE) at a cloud storage company suspects some accounts in her territory already use the product, yet nobody in sales has a deal open with them. At Anthropic, business development reps use Claude for ad-hoc AE requests, John Albert wrote on August 7, 2026; an AE curious about a top account's usage trends can get a descriptive dashboard from one prompt. For the hidden-account question, one of Albert's favorite workflows is an "undiscovered usage" prompt. It considers an AE's full book and finds account-level usage signals where there is not yet a sales opportunity. Albert says this is often a great signal to begin reaching out and working with the customer to optimize their usage and experience with Claude.